Moving up one step from Claude Sonnet 5 brings a developer to Claude Sonnet 5.5, which remains available on the Claude API as the previous Sonnet. The tokenizer carries over, as do the rates of $2 and $10 per million input and output tokens; cache reads differ and cost $0.10 per million. Effort levels have been recalibrated, and `high` applies when none is set. Claude Sonnet 5.5 thinks adaptively by default, within 1M tokens of context and 128K of output.